**Q: Coming from Python, where I call `until_done()` on Claude's tool runner. I'm porting to the TypeScript SDK, so which method gives me the final message there?**

You don't need a method: in TypeScript you `await` the runner object itself. The tool runner is the beta SDK helper that runs the tools Claude calls and sends back the results, and awaiting it yields the final message when you have no use for the intermediate ones. In this example, `getWeatherTool` and `calculateSumTool` are tools you defined earlier with the SDK helpers:

```typescript
const client = new Anthropic();
const runner = client.beta.messages.toolRunner({
  model: "claude-opus-5-6",
  max_tokens: 1024,
  tools: [getWeatherTool, calculateSumTool],
  messages: [{ role: "user", content: "Weather in Paris? And 15 + 27?" }]
});

const finalMessage = await runner;
```

Read the reply from the `text` blocks in `finalMessage.content`.